`check_fillable_fields` is the first script that FORMS.md, in the pdf skill of the research-agent demo (anthropics/claude-agent-sdk-demos), tells Claude to run when it needs to fill out a PDF form. The script checks whether the PDF has fillable form fields, and it is run from the directory that contains FORMS.md:

```
python scripts/check_fillable_fields <file.pdf>
```

Its result decides which instructions Claude follows next: the part headed "Fillable fields" or the part headed "Non-fillable fields".